**What should I double-check right before clicking Link account in Anthropic's Verification Portal?**

Confirm which Anthropic organization you're signed in to. Its name appears at the bottom of the portal's sidebar, and clicking the name lets you select another organization.

This check matters because you can't unlink a linked cloud account yourself, and you can't move it to another organization yourself either. Either change means contacting your account team or Anthropic support. One caution about that organization picker: if you offer Enterprise Frontier Safeguards to your customers, don't switch to your internal organization until it's linked to the one serving your customers, as doing so can block that link.